**How do I get every self-hosted session to remind Claude to commit and push?**

Install a `Stop` hook, which runs when Claude finishes responding, on the runner host of your Claude Code self-hosted environment (public beta, Team and Enterprise plans). Anthropic's reference implementation has two parts. First, save its nudge script, which prompts Claude once per turn about uncommitted changes or unpushed commits, as `~/.claude/hooks/stop-hook-nudge.sh` and make it executable. Second, merge this block into `~/.claude/settings.json`, which the runner seeds into every session:

```json
{
  "hooks": {
    "Stop": [
      {
        "hooks": [
          {
            "type": "command",
            "timeout": 10,
            "command": "\"$CLAUDE_CONFIG_DIR/hooks/stop-hook-nudge.sh\""
          }
        ]
      }
    ]
  }
}
```